**The `Artifact` tool in the TypeScript Agent SDK**

`Artifact` is a tool in the TypeScript Agent SDK whose input type is `ArtifactInput`. It has two jobs: publishing a local `.html` or `.md` file as a hosted artifact page, and listing the artifacts the user has published. Leaving out `action`, or passing `"publish"`, publishes the file named in `file_path`, a field the publish action requires.

```json
{ "action": "publish", "file_path": "report.html" }
```

Although the types are exported, the tool is off by default in Agent SDK sessions. Publishing also depends on meeting every condition in the artifacts availability table, and sessions authenticated with an API key do not meet them.